Analytics tables kept in BigQuery, Snowflake or a similar database make up what is called a data warehouse. When a team's answers come from such a warehouse and its questions come up in Slack, Claude Tag links the two: a question typed in the channel becomes a warehouse query, and the query becomes a chart. Teams in that position are the intended audience for answering data questions with Claude Tag, provided their channel is connected to the warehouse.